**Egress policy: what it covers for the browser toolset**

An egress policy is a set of outbound network rules on the container that runs the browser for Claude's browser toolset (beta, Python and TypeScript SDKs). It can block link-local addresses and private network ranges, and it handles what no URL check can see. Placement matters for one case: rules enforced outside the container can't block loopback, meaning `localhost` and `127.0.0.1`. The SDK doesn't set up these rules, so they are part of your deployment.